**Finding the record of what a helper did**

Owen, a freelance web developer, got a short summary from a Claude Code helper that audited his stylesheets. He wants to look at the underlying record and refer to that exact helper later, but he has been scrolling the main chat without finding either.

The helper is a subagent, which works in its own context window and returns only a summary. Claude Code stores each subagent's transcript as a separate file named `agent-{agentId}.jsonl`:

```text
~/.claude/projects/{project}/{sessionId}/subagents/agent-{agentId}.jsonl
```

The agent ID, the identifier Claude can use to resume that subagent, is part of the file name, so Owen can find IDs in that `subagents/` folder. He can also skip the file system and ask Claude for the agent ID directly.